**Briefing: what the Zyte Web Data plugin hands over**

*Subject.* Zyte Web Data for Claude Code is a plugin on the Claude plugin marketplace. Its listing claims that it converts prompts written in plain English into production-ready Scrapy spiders, the crawling programs that collect data from websites. This briefing lists what a user ends up with, as the listing describes it.

*A typed schema.* The schema sets out which fields will be extracted. The plugin finds extractable fields on the target website automatically, and the typed schema is built through an interactive approval loop with the user.

*Page objects and spiders.* Extraction code takes the form of web-poet page objects, which the listing calls maintainable. Navigation spiders are generated alongside them.

*Two kinds of checks.* The page objects come with pytest test suites. The plugin also validates everything by running automated test crawls.

*Dependencies.* Each project is scaffolded, meaning set up with its starting structure, with all necessary dependencies. The listing names three of them:

- `scrapy-poet`
- `scrapy-zyte-api`
- `web-poet`

*The project itself.* All of these pieces are wired into a standard Scrapy project, and the user can run that project independently.